When a plugin is absent from the Claude Agent SDK init message's `plugins` list, one thing to check is whether the configured location sits at the right level of the directory tree. Find the folder that contains `skills/`, `agents/`, `hooks/`, `commands/`, or `.claude-plugin/`. That containing folder is the plugin root, and it is what `path` should name. In Python, a plugin with `my-plugin/agents/` is configured like this:

```python
from claude_agent_sdk import ClaudeAgentOptions

options = ClaudeAgentOptions(plugins=[{"type": "local", "path": "./my-plugin"}])
```